"Why not keep a long document of instructions?" asks Tobias, an engineering manager whose team uses Claude in a chat app, in the terminal and through its own backend. He wants to know what a packaged approach would offer.

Anthropic describes Agent Skills, folders of instructions, scripts, and resources that Claude loads when needed, with four properties:

- Composable: skills stack together, and Claude automatically identifies which ones are needed and coordinates their use.
- Portable: the format is the same everywhere, so a skill built once works across Claude apps, Claude Code, and the API.
- Efficient: only what is needed loads, when it is needed.
- Powerful: skills can include executable code for tasks where traditional programming is more reliable than token generation.

Portability matters most for Tobias, since one skill can serve all three places where his team works.